`allowAppleEvents` is a boolean option of Anthropic Sandbox Runtime (srt), default false, that allows Apple Events and Launch Services open requests from the macOS sandbox. Without it, `open`, `osascript` and anything that opens URLs or scripts other apps via AppleScript fails with AppleScript error `-600` ("Application isn't running") or LaunchServices errors (`-10822`, `-54`). The README warns that enabling it means the sandbox no longer provides code-execution isolation: a command can launch applications via `open` with no user prompt, and they run outside the filesystem and network restrictions. Scripting already-running apps is additionally gated by the user's per-app TCC automation consent.